An employee record whose manager is another employee record is naturally written as a schema that refers to itself, but the Claude API will not enable such a tool for programmatic tool calling, the feature in which code written by Claude invokes tools (code execution version `code_execution_20260120` or later). The nested input can still be accepted if the shape is explained in words and the reference is dropped. In `input_schema`, that means swapping the recursive property for a plain `{"type": "object"}` with a `description`:

```json
{
  "manager": {
    "type": "object",
    "description": "An employee record with the same fields: name and an optional manager"
  }
}
```